Reading intellectual property clauses one at a time can miss failures that appear only when the clauses are compared with each other. Five comparisons address this: license grant against the scope of the licensed material, warranties against the grant, indemnity against the warranty, the effect of termination on the license, and the agreement against related statements of work, order forms or side letters. These five make up Step 4, cross-clause consistency, of `/ip-clause-review`, a skill in the ip-legal plugin that Anthropic publishes in its claude-for-legal repository on GitHub.